# On-call guide: what to ask before escalating a Claude Tag API failure

Some failures of the Claude Tag API (beta, header `experimental-claude-tag-2026-10-21`, for Claude Enterprise organizations only) call for a question to someone else rather than a code change. A Bundle, mentioned below, holds repositories, plugins, credentials and domain entries.

**Ask the Anthropic account team, "What can our organization change?"** Use this question for three `403` codes that describe limits on the organization and not on the API key: `claude_tag_writes_not_enabled` (access is read-only), `remote_sessions_not_enabled` and `compliance_configuration_restricted`.

For the last code, note which requests fail, because it has two causes:

| Cause | What the API does |
| --- | --- |
| Restricted compliance configuration, such as zero data retention | Refuses each `POST`, even one that only clears a value, and accepts `DELETE` |
| Customer-managed encryption key | Can refuse some requests |

**Ask the account team, "Does our organization store data outside the US?"** Raise this when limited retries haven't cleared a `503` on a request that adds or updates something in a Bundle. Stop retrying at that point. Such an organization receives a `503` for every added repository or plugin, and for every added or updated credential or domain entry.

**Check GitHub: "Does anything block Claude's GitHub App?"** This applies to a lasting `503` on repositories, where the cause is that GitHub failed or refused Claude's requests, or that Anthropic couldn't finish a check. Go through each GitHub organization in the Bundle and look for a block such as an IP allowlist. A `503` on plugins has different causes: Anthropic couldn't read the list or complete a check.

**Contact support** when a persistent `503` is explained by neither the data location nor a blocked GitHub App.